**Q: How can I tell why Claude stopped generating? I'm consuming the Claude API stream over plain HTTP, and `message_stop` sounded like the obvious place.**

The name is suggestive, but `message_stop` only marks the end: its payload is `{"type":"message_stop"}` and nothing more. The reason arrives in the Server-Sent Event just before it, `message_delta`, under `delta.stop_reason`:

```
event: message_delta
data: {"type":"message_delta","delta":{"stop_reason":"end_turn"},"usage":{"output_tokens":12}}

event: message_stop
data: {"type":"message_stop"}
```

In this reply the stop reason is `"end_turn"`. Save `delta.stop_reason` to a variable when `message_delta` comes in, and it will be available by the time `message_stop` closes the stream.